**Messages that `startup()` holds**

`startup()` in the TypeScript Agent SDK keeps everything the Claude Code subprocess emits before the initialize handshake completes. For a `SessionStart` or `Setup` hook, that includes its `hook_started` message and only the newest of its `hook_progress` messages from that period, which carries all of the hook's output so far. The held messages arrive once you call `.query()` on the returned `WarmQuery` handle and iterate the result.

```typescript
import { startup } from "@anthropic-ai/claude-agent-sdk";

const warm = await startup();
for await (const message of warm.query("What files are here?")) {
  console.log(message); // includes the held messages
}
```